Tobias built a dashboard for a research agent on Claude Managed Agents (beta) that spawns several session threads at once. His runtime estimate keeps coming out too high, and he notices two similarly named numbers that disagree.

The session object returned by Create Session (`POST /v1/sessions`) has two fields called `active_seconds`, and they count differently. `stats.active_seconds` sums each thread's own active time. `usage.active_seconds` counts overlapping activity from concurrent threads only once, measuring the time when at least one thread was running. If two threads run during the same 60 seconds, that period adds 120 to the `stats` figure and 60 to the `usage` figure.

Tobias was reading the `stats` field. Runtime cost is priced on `usage.active_seconds`, so his cost panel should read that one instead. Both fields are optional numbers.